**Stop setting the role field when building Claude API messages in C#, Go, or Java**

Assigning a role to a generic message object is no longer how messages are built in the SDK majors for API version `2026-10-21`. The type or factory you pick carries the role.

* Java v3: the builder methods `MessageParam.builder()` and `toBuilder()` were removed, so call `MessageParam.ofUser("Hello, Claude")`, `ofAssistant`, or `ofSystem`.
* Go v2: leave `Role` out and fill one union field, as in `anthropic.MessageParam{OfAssistant: &anthropic.AssistantMessageParam{Content: blocks}}`.
* C# v13: write `new UserMessageParam("Hello, Claude")` or `new UserMessageParam { Content = "Hello, Claude" }`, and rely on the implicit conversion to `MessageParam`.